**Why a Rust program that calls Claude adds `tokio`**

The example Rust request to Claude is awaited inside an entry point declared like this:

```rust
#[tokio::main]
async fn main() -> anthropic::Result<()> {
    Ok(())
}
```

That attribute explains the dependency installed by `cargo add tokio --features macros,rt-multi-thread`. The return type comes from a second dependency, installed with `cargo add anthropic`. This crate, listed on crates.io under the name `anthropic`, is Anthropic's Rust SDK, which is a beta.